When a Model Context Protocol (MCP) server on version 2026-07-28 succeeds in handling `resources/templates/list`, the client's request for its resource templates, it replies with a JSON-RPC message of three fields. `jsonrpc` is `"2.0"`, `id` is a `RequestId`, and `result` is a `ListResourceTemplatesResult` containing the templates. The full message, envelope included, has the type name `ListResourceTemplatesResultResponse`.